The prompts behind a wedding-planning assistant were tuned for Claude Opus 5, and the owner does not want to change models. Couples find the long itinerary answers slow to finish, so he asks whether this model can write more quickly and where.

Fast mode does that, giving up to 2.5x higher output tokens per second at premium pricing with no change to intelligence or capabilities. On Claude Opus 5 it is a research preview, and the first step is to contact your account manager for access.

The preview is listed only for the Claude API, through the Messages API and Managed Agents. Neither Google Cloud platform nor Microsoft Foundry lists fast mode for Claude Opus 5. With access granted, a Messages API request sets `speed: "fast"` and includes the `fast-mode-2026-02-01` beta header, while a Managed Agents agent sets `speed: "fast"` on its model object.